**Design note: seeing and controlling what a Claude session does**

Three Claude Platform features deal with oversight of sessions. They cover different products and answer different questions.

*Who decides whether a tool call runs?* In Claude Managed Agents, a permission policy governs tool calls. Since September 10, 2026, one of the policies is `auto`. Under it, the server looks at every agent or MCP tool call and picks one of three outcomes: run the call, deny it, or pause until you approve. The result is visible in the event stream. Both `agent.tool_use` and `agent.mcp_tool_use` events carry an `evaluation` field that reports how the call was evaluated, next to `evaluated_permission`.

*How does a person respond to a paused call?* Version 1.32.0 of the `ant` CLI introduced a command that attaches a terminal to a Managed Agents session:

```
ant beta:sessions connect
```

Once attached, a developer can watch the session live, send it messages, and allow or deny calls that await approval. Adding `--web` serves the Claude Console's session viewer locally and opens the session in it.

*How does an organization retrieve Claude in Chrome transcripts?* That belongs to the Compliance API. Its local session endpoints, which cover sessions on users' machines, have also returned Claude in Chrome transcripts since September 18, 2026. These sessions have the `product_surface` value `claude_in_chrome`. The capability is in beta for Claude Enterprise organizations, and it works with an existing Compliance Access Key and the `read:compliance_user_data` scope.